A county library system already pays for the Claude usage in its cataloguing assistant. A newly hired billing manager finds the connect button, and the app sends her through the approval page a second time. The developer wonders what the back end will get.

In Linked billing on Claude Platform (beta), this is a repeat approval: the app sent a customer to approve for a user profile that already has a connection. The result of the code exchange, the step after approval that returns the connection ID and tokens, depends on two things: the existing connection's scopes and the new approval's scopes.

- `billing:attribution` again returns the same connection ID and a new access token.
- `billing:attribution offline_access` again returns `invalid_grant`, and the connection is unchanged.
- Other scopes end the earlier connection and create a new one with a new ID.